**Table study: which rate limit is enforced in a Claude Platform workspace?**

Workspaces divide an organization's Claude API usage, and each can carry its own spend and rate limits to prevent overuse and spread resources fairly. The table uses made-up figures: an organization allowed 900 requests per minute on a model, with four workspaces.

| Workspace | Value configured | Ceiling for that workspace |
| --- | --- | --- |
| Prototype | none | 900 |
| Reporting | 200 | 200 |
| Storefront | 800 | 800 |
| Backfill | 1,500, written through the Rate Limits API | 900 |

**Prototype** has no setting of its own, so it matches the organization's limit.

**Reporting** and **Storefront** show the use that workspace limits are built for, which is holding a workspace below the organization's level.

**Backfill** shows a trap for automation. The Rate Limits API reads current organization and workspace rate limits and sets workspace rate limits. When it receives a workspace value above the organization's, it stores the value, yet the lower of the two numbers is the one enforced. A successful write of 1,500 therefore buys no extra capacity, because a workspace limit cannot raise an organization limit. A script can catch this by reading the organization's value through the same API and comparing before it writes.

The last column also deserves a sum. Reporting and Storefront alone come to 1,000, which exceeds 900. That configuration is allowed, since workspace limits may total more than the organization's. The organization-wide limit still applies at all times, so the four workspaces together remain bound by 900 requests per minute. A workspace's figure is the most it may use, and the shared ceiling can be reached first.